**Troubleshooting: 400 and 404 errors from the Security posture results endpoint**

These entries apply to `GET /v1/compliance/organizations/{organization_id}/security_posture` in the Compliance API, which returns an organization's security control results.

*Symptom: 400 on a request with no query string.* Check the headers. `anthropic-version` is mandatory here, and leaving it out is rejected with 400. A working request sends, for example, `anthropic-version: 2026-10-21`.

*Symptom: 400 after adding a filter or page size to the URL.* The endpoint takes no query parameters at all, so any one of them triggers a 400. Remove the query string. Paging parameters would serve no purpose, since the response is not paginated, and filtering has to happen in your own code after the response arrives.

*Symptom: 404.* The `organization_id` in the path is not the `uuid` of a linked organization. Call the List organizations endpoint and copy the `uuid` from there; every other value gets a 404.

*Question: where is the URL for one control, or for a summary?* Neither exists. The endpoint has no subresources, and each call reads one complete organization.

*Question: does my key qualify?* The call needs a Compliance Access Key that covers the organization and carries `read:compliance_org_data` or `read:org_audit`. Also consider the key's reach. A parent-organization key may name any linked organization, but a single-organization key is limited to its own organization, so it cannot be reused in a loop over other linked organizations.